Nextflow Pipelines, Instrument Data Converter and Scientific Problem Selection are three analysis skills in Anthropic's bio-research plugin. Nextflow Pipelines runs nf-core pipelines for RNA-seq, WGS/WES and ATAC-seq. Instrument Data Converter takes lab instrument output and converts it to Allotrope ASM format. Scientific Problem Selection is a systematic framework for choosing research problems.